**Q: What's ClassDojo's stated mission, and how does AI fit into it?**

ClassDojo's mission is "to give every child on Earth an education they love." Anthropic's case study on the company says ClassDojo envisions an educational future in which AI closes opportunity gaps and makes high-quality learning accessible to all, and that it is working toward its mission through its work with Anthropic and Claude. Brendan Kereiakes, ClassDojo's Product Lead for Core, Growth & Teacher AI, described the plan as building "an ecosystem of AI-powered experiences for kids, families, and teachers," with AI at the core of those products.